**Q: Does each Claude for Legal plugin have its own folder layout that I need to learn?**

No, every plugin directory in Anthropic's Claude for Legal repository has the same shape:

```
<plugin>/
  .claude-plugin/plugin.json
  CLAUDE.md
  README.md
  skills/
  agents/
  hooks/
```

`CLAUDE.md` is a template practice profile, which gets filled in when you run `/<plugin>:cold-start-interview`. Each skill in `skills/` is a slash command of the form `/<plugin>:<skill>`, for example `/legal-clinic:memo`. The last two folders matter only where a plugin has such items: `agents/` holds scheduled agents, if any, and `hooks/` holds pre- and post-tool hooks, if any.